Cache invalidation in Claude API prompt caching needs only a tiny difference in the rendered prompt. Three examples are a timestamp whose value has changed, JSON whose keys were serialized in another order, and a `tools` list containing a different tool. In each case the bytes stop matching at the point of the change, and every `cache_control` breakpoint from that position onward is invalidated.